**Verifying what a Claude Code mod saved**

To assert that a mod persisted a count of 2, its test needs storage that the test itself can inspect. An ordinary `Map` serves: writes from the mod land in it, reads come out of it, and the final `expect` looks up the key. The connection is made by answering the `store.set` and `store.get` events with `on`, which stubs `$.store` for that test.

```typescript
import { expect, test } from 'claude-code/testing'

test('saves the count', async ($, on) => {
  const saved = new Map<string, unknown>()
  on('store.set', ($, e) => {
    saved.set(e.key, e.value)
    return { value: undefined }
  })
  on('store.get', ($, e) => ({ value: saved.get(e.key) }))

  /* mount the pane and press the counter button twice */

  expect(saved.get('count')).toBe(2)
})
```